**Q: I'm brand new to Streamlit. How do I take what the customer types, send it to my Claude chatbot, and show something while it's working?**

Anthropic's Python customer support example does this in one block. `st.chat_input` captures the text, and `st.chat_message("user")` echoes it straight away. Inside an assistant message and a spinner, the app reserves an empty placeholder with `st.empty()`, asks the bot for a reply, and fills the placeholder with Markdown:

```python
if user_msg := st.chat_input("Type your message here..."):
    st.chat_message("user").markdown(user_msg)

    with st.chat_message("assistant"):
        with st.spinner("Eva is thinking..."):
            response_placeholder = st.empty()
            full_response = chatbot.process_user_input(user_msg)
            response_placeholder.markdown(full_response)
```

`st` is the `streamlit` module, Eva is the example assistant's name, and `chatbot` is an instance of `ChatBot`, the app's own class wrapping the Anthropic SDK.